**Keeping Contextual Embeddings affordable in production**

Cost is a practical concern for teams that add context to every chunk before embedding it, the Contextual Retrieval technique known as Contextual Embeddings. The feature that helps control this cost and makes the method workable in production is prompt caching. Its platform availability, as stated in the Claude Cookbook's contextual retrieval guide of September 13, 2024, covered Anthropic's first-party API at that date, while support on AWS Bedrock and GCP Vertex was listed as coming soon.